A presentation that needs a company logo, a picture of a product or a team photo depends on image files that you provide, since finding or creating photos is something Claude may not be able to do. When the deck is built with Claude Slides, attach those images to the conversation in which you ask for the deck. The other route is manual: drop each image onto the slide where it belongs.